During a partial rollout of Inference hooks, meaning a rollout percentage under 100, a Claude Enterprise administrator can see what share of the AI security server's verdicts are denials. The settings page calls that metric **Block rate**. The same endpoint health area sums up the endpoint's state as Healthy, Tripped or Not enforcing, or as Not configured until someone saves an endpoint. That summary is the **Endpoint status** reading.